Last week a university administrator, Ingrid, stopped the department's Linux servers from running their folder-creation scripts for Claude Desktop remote sessions. Now a student reports that deleting an older session no longer removes its folder.

The two effects share a cause. In Claude Desktop SSH remote sessions, the host's `WorktreeCreate` hook makes the session's folder (18.57950.1 or later, Linux host), and the `WorktreeRemove` hook can delete it when a user deletes the session (19.28495.1 or later). The settings that turn off the first hook turn off the second as well:

* `EnterWorktree` in `disabledBuiltinTools` in Claude Desktop's configuration, for every host.
* `disableAllHooks` in a host's Claude Code managed settings, for that host.

If Ingrid uses managed settings, she follows "Add a key to Claude Code managed settings," because new managed settings can replace Claude Desktop's policy, including the sandbox.